**Permission mode of automatically copied scheduled tasks**

The automatic copy of earlier third-party sessions in Claude Desktop on 3P maps a scheduled task's permission mode in two ways. A task that previously ran on **Auto** or in bypass permissions mode arrives on **Auto**, provided the app offers that mode. All other tasks arrive with no permission mode. Until you choose a mode again for such a task, its runs pause and wait for you whenever they need an approval.